The monthly total on a bookkeeper's expense view dropped overnight, and Marta, who maintains the tool, wants to trace how it happened. Several pieces of code write to that data, and her current approach is to scatter print statements and wait for a repeat. The tool grew out of the email agent demo in anthropics/claude-agent-sdk-demos.

The demo's UI State and Components Specification lists auditability among the benefits of its architecture: all state changes are logged. UI state is the persistent, structured data in the database that React components render, and actions and listeners update it with `uiState.set(stateId, data)`. If Marta keeps the expenses in a UI state such as `financial_dashboard`, each change to it is logged under this design. For extra notes of her own, the TypeScript `ActionContext` also offers `log(message, data?)`.